**What the `predefined_agents` cap counts**

`predefined_agents` accepts up to 20 unique agents per list in Claude Managed Agents (beta). The `multiagent` block has two such lists, one under `subagents` and one under `workflows`, and each has its own allowance of 20. The number refers to distinct agents named in the list, and running copies aren't counted against it. A lead agent can call several copies of the same subagent, and the session's thread limit is what bounds those copies.